**I'm adding an OpenTelemetry destination in the Claude Console, and after I picked my vendor the form stopped asking for an endpoint URL. Did I break something?**

Nothing is broken. The **Provider** field names the observability platform that will receive the Claude API's spans. When you select a platform from the list, the Console asks for that platform's own details, such as an API key. Those details take the place of three fields: **OTLP endpoint URL**, **Request headers** and **Traces endpoint URL**.

If your observability platform isn't listed, choose **Custom**. You then describe the endpoint yourself, entering the base URL, the headers to send and, optionally, a separate traces URL.